Claude Mythos 5 has the earliest reliable knowledge cutoff among the models Anthropic compares it with. That cutoff, the date through which a model's knowledge is most extensive and reliable, is Jan 2026, and its training data cutoff is Jan 2026 too. Claude Fable 5.2 and Claude Haiku 5.5 reach Jun 2026, while Claude Opus 5.6 and Claude Sonnet 5.6 reach Oct 2026.